**Conduct, demand, deadline, preservation, reservation, signature: what does the ip-legal cease-desist skill specify for each?**

The cease-desist skill of the ip-legal plugin, in Anthropic's claude-for-legal repository, sets these requirements for a cease-and-desist letter. The infringing conduct is described specifically: who, what, where, when and the evidence. The demand is numbered, specific and proportionate. A deadline means a calendar date plus a method of confirmation.

The preservation demand covers documents, communications and metadata related to the accused conduct. For the reservation of rights, the skill gives the wording "without waiver of any claims or remedies, whether at law or in equity". The signature block names the approver from the practice profile, the plugin's configuration file that records the user's enforcement posture and approval matrix.